Compaction of a conversation in Claude Code can cut down a skill you invoked earlier: afterward, Claude Code can keep only the start of that skill's content. This is one reason Claude may follow a skill at first and stop later. Two responses help. Invoke the skill again to bring back its full content, and when authoring, place the most important instructions near the top of `SKILL.md`, the file that holds the skill's instructions.